**Bug report: invoice assistant rejected with HTTP 400 on two code paths**

*Environment:* Claude API, model `claude-opus-5-6` (Claude Opus 5.6).

*Path A, first request.* The extraction step forces the model to call an invoice-parsing tool, supplies the opening characters of the assistant's reply (a technique called prefill), and sets sampling parameters, the settings that shape how output tokens are chosen. The request returns a 400 error.

*Path B, later turns.* The follow-up chat works until an accountant corrects a vendor name. The app rewrites that name in the stored earlier message, then resends the history along with the thinking blocks from previous responses. That request also returns a 400 error.

*Triage comment.* These look like two separate problems.

Path A contains three suspects at once. Forced tool use, prefill, and sampling parameters are each settings that can make Claude Opus 5.6 return a 400 error. They are examples and may not be the complete list, so removing them does not prove the request is valid. Compare every field against "Request requirements" in the model's migration guide: https://platform.claude.com/docs/en/models/opus-5-6/migration-guide#request-requirements.

Path B matches a different cause. Editing earlier turns and then returning thinking blocks to Claude Opus 5.6 can trigger a 400 error. The vendor-name rewrite is such an edit. The reasoning behind the rejection is laid out on the "Preserved thinking" page, https://platform.claude.com/docs/en/build-with-claude/preserved-thinking, and whoever takes this ticket should read it before redesigning the correction feature.

*Next step:* split this report into two tickets and test each path separately.